A private tutor is asked by a family whether any students have improved their grades with an AI study app. Anthropic's case study on Solvely.ai, a Claude-powered learning platform, gives two individual examples. A physics student went from 62% on their first midterm to a B average and said, "Instead of copying answers, I'm learning to solve problems on my own." An AP Calculus student rose from C to B+ within two months and credited the explanations: "The breakdown of each step and explanation of WHY we do each part made everything click." These are results for two particular students, so the tutor should present them to the family as individual accounts.